**Git behaving differently in a self-hosted runner's lifecycle hooks**

Operators of a Claude Code self-hosted runner saw git change in two ways inside lifecycle hooks on September 22, 2026, with version 2.1.280. A hook folder or program named in the runner's shared git files was no longer honored there, because git was changed to ignore them. Remotes given as a local path or as a `git://` address also gained a prerequisite in those hooks. A lifecycle hook that uses either kind of remote needs `GIT_ALLOW_PROTOCOL`.